**Switch direction and preserved thinking**

The direction of a mid-conversation model switch on the Claude API decides whether earlier reasoning in `thinking` blocks gets used. It has no bearing on whether the request succeeds: as of 2026-09-03, upgrades and downgrades both return 200. In an upgrade from Claude Opus 5 to Claude Fable 5.1, the older blocks are kept and fed to the model. In a downgrade from Claude Fable 5.1 to Claude Opus 5, the Claude Fable 5.1 blocks are left out of that call.